**`limited` networking and the server-side web tools**

`limited` is a networking mode for cloud environments in Claude Managed Agents (beta header `managed-agents-2026-04-01`), and it comes with a host list called `allowed_hosts`. Although `web_search` and `web_fetch` execute on Anthropic's servers instead of inside the sandbox, this mode applies `allowed_hosts` to both of them. Neither `unrestricted` networking nor a self-hosted environment places any limit on the two tools. Domain lists on the individual tools (`allowed_domains` or `blocked_domains`) narrow their reach further.